**How can a project delete damage a chat without deleting it?**

*New to Claude Enterprise, and confused. I heard that removing a project that was upgraded from classic can leave chats half working. How does that happen?*

A chat in a classic project can continue in a session in the cloud. Upgrading the project to the new projects experience moves most of the owner's sessions in it to the new project. When you later call the Compliance API's Delete project on the new project, it can delete some of those sessions.

The chat whose session is gone stays, and Get chat messages still returns its messages. It can, however, stop taking new messages and lose content that only its session held. If you want the chat removed as well, call Delete chat, which is permanent and needs `delete:compliance_user_data`.